When his main weather provider goes down mid-conversation, Gareth wants his farm-planning agent to switch to a backup implementation of the same lookup. The model has already asked for a forecast in the message that his loop is handling.

`runner.add_tools()` in the Anthropic Python SDK tool runner handles the swap, provided the runner was created with `betas=["inline-tools-2026-09-15"]`. If a tool of the same name is already there, the new function tool (one defined with `@beta_tool`) replaces it straight away. The call that the model has already made in the current message runs the new function.

```py
for message in runner:
    if provider_is_down():
        runner.add_tools(backup_forecast)  # same tool name as the existing one
```

For a function tool in general, the model can call it from the request that carries its definition.